**Q: Someone told me to put WSL2 in mirrored mode so Claude Code detects my JetBrains IDE, and said it works on any Windows version. How do I set it up?**

It does not work on every version: mirrored networking requires Windows 11 22H2 or later. On Windows 10, use a Windows Firewall rule that allows WSL2 traffic instead. That rule is also the recommended fix in general, with mirrored networking as the alternative.

If your Windows version qualifies, add these lines to `.wslconfig` in your Windows user directory:

```ini
[wsl2]
networkingMode=mirrored
```

Then restart WSL by running this from PowerShell:

```powershell
wsl --shutdown
```